Before a back end can look up whether a customer is linked, or use the unlink endpoint, it needs the right identity and the right token. In the Claude Platform OAuth beta, that identity is the app's operator service account, and its access token comes from Workload Identity Federation. The federation rule that issues the token has to carry a particular scope, and a rule left at its default already does: `workspace:developer`.